**A teammate wants to wrap every Claude API call in our production handler with timers, always on, for a latency experiment. Reasonable?**

Put the timers somewhere more contained. Timing code added to measure Claude API latency belongs in the eval's runner, which is the harness that runs your test tasks and checks answer quality. Where the application has no logging of its own, put the timing code behind a flag instead. The runner is a natural home because a latency change only counts as a win when the eval shows that quality held and a measurement shows that the wait fell on your workload. Treat settings that are only being measured the same way: keep them in a test runner or behind a flag.